Halfway through a week of fact-checking, a magazine researcher wonders whether she has enough allowance left to read another large stack of pages, and when her allowance starts over. She is using Lyrenth, the Claude marketplace plugin that reads public web pages as clean Markdown, and it includes a tool for this question. `check_usage` reports four things: her plan tier, the credits she has used, the credits she has remaining, and the reset date. It sits beside the plugin's two reading tools, `read_url` for one page and `read_urls` for batches of up to 20. With the remaining credits and the reset date from `check_usage` in front of her, she can decide whether to continue now or wait.